A teammate's note on a PHP comic-book cataloguing project reads "use `withRawResponse()` to see what the server sent back." The developer picking up the ticket needs the HTTP response for one regular Claude call and one beta call, and can't get the note's advice to work.

That method doesn't exist in the Claude API PHP SDK. The accessor is `->raw`, placed between the resource and the method, and it returns the HTTP response. Its methods take a single array of the usual camelCase keys, such as `'maxTokens'`, instead of named arguments:

```php
$response = $client->messages->raw->create([
    'model' => 'claude-opus-5-6',
    'maxTokens' => 1024,
    'messages' => [['role' => 'user', 'content' => 'Hello']],
]);
$message = $response->parse();
```

`parse()` turns the response into the normal result. For the beta call, `$client->beta->messages->raw` works the same way, with `'betas'` supplied as one more key in the array.